A Claude API request can't carry a fallback credit token and the `fallbacks` field together. Receiving a token is a different matter. A request sent with `fallbacks` may still end in a refusal, and that refusal includes the token fields and may hand back a token. The reason is that each server-side fallback beta, `server-side-fallback-2026-06-01` as well as `server-side-fallback-2026-07-01`, doubles as a fallback credit beta.